**Troubleshooting: Claude's Microsoft 365 connector with an Outlook.com, Hotmail, Live, or MSN account**

These entries apply to personal Microsoft accounts, which can be connected on Claude's Free, Pro, Max, and Ultra plans. The personal account option doesn't appear on Team and Enterprise plans.

**Claude can't set a vacation reply or manage mail filters.**
This is expected. `outlook_set_vacation`, `outlook_create_filter`, and `outlook_delete_filter` aren't offered to personal accounts.

**Claude can't use its availability tools.**
Neither `find_meeting_availability` nor `outlook_find_available_time` is part of the personal account tool set.

**Claude can't search or send Teams messages.**
Personal accounts don't get the Teams tools or `chat_message_search`. Apart from these and the five tools named above, they get the connector's other tools.

**Claude can't open a meeting transcript or a SharePoint page.**
The `read_resource` tool exists for personal accounts, but it can't read meeting transcripts, SharePoint sites or pages, or Teams content.

**A person expects "Always allow" to be locked for the tool that sends email.**
"Always allow" is a tool permission under which Claude may use a tool without asking first. The connector's "Always allow" limits, which can stop Team and Enterprise users from choosing that setting for certain tools, don't apply to personal accounts. On Free, Pro, Max, and Ultra plans, outside "Automatically approve" mode, Claude asks by default before sending email, and each user can choose "Always allow" for that tool.

**A write tool is still restricted after "Always allow" is chosen.**
The absence of those limits doesn't remove the other controls. Rate limits, the attachment restriction, and attribution continue to govern write tools on personal accounts.